Traceability of every output back to its origin is one of the claims made for a finance plugin in the Claude Marketplace. That claim accompanies a list of uses: plain-language questions, report building, analysis, and automations that run across tools. The plugin described this way is Aleph, which connects Claude to a user's live finance data, and both the uses and the traceability claim come from Aleph's marketplace listing.